Microsoft Foundry keeps two model lists for on-demand compaction, the Messages API beta in which a request with the `compaction` parameter gets a conversation summary back from Claude. The list that applies depends on hosting. Microsoft Foundry (hosted on Anthropic) supports 17 models, and Microsoft Foundry (hosted on Azure) supports 7. Check the hosting type first, because a model listed for the Anthropic-hosted offering may be missing from the Azure-hosted one. Both need the `compact-2026-09-04` beta header.